**`CLAUDE_CODE_MAX_SUBAGENT_SPAWN_DEPTH` (Claude Code environment variable)**

`CLAUDE_CODE_MAX_SUBAGENT_SPAWN_DEPTH` sets the number of subagent layers allowed below the main Claude Code conversation. The default is 3 (it was 1 before v2.1.219): subagents can spawn their own subagents, and one at the third layer can't spawn further. A value of `1` turns nesting off. The variable accepts a positive whole number in plain digits and ignores anything else, so the limit can be adjusted but not removed. It requires Claude Code v2.1.217 or later.

```bash
export CLAUDE_CODE_MAX_SUBAGENT_SPAWN_DEPTH="1"
claude
```